The Dreams research preview on Claude Platform expanded its model support on July 10, 2026. Two models joined the supported list in that release, Claude Fable 5 and Claude Sonnet 5. Dreams carried the research preview label at the time, and it still had that label on August 1, 2026, when a later release added support for Claude Opus 5.